To put a Claude research analyst in a browser chat, a developer needs a chat surface, a server and an agent. One working arrangement uses Vercel's Chat SDK web adapter for the surface, a long-running Hono-based Node server in the middle, and a single Claude Managed Agents session for each conversation. Messages travel from `useChat` to `/api/chat` and reach the `onDirectMessage` handler, while a sidebar shows the sessions. Anthropic publishes this arrangement as the Chat SDK × Claude Managed Agents quickstart, in the `managed-agents/chat-sdk` directory of the anthropics/claude-quickstarts repository on GitHub.